An approval screen for a deployment agent sometimes stays empty although a tool call is waiting for a human decision. The developer's code waits for the session to go idle before showing the prompt.

That wait is the problem. In the Claude API's Managed Agents sessions (beta), a `session.status_idle` event can list the pending call's id in `stop_reason.event_ids`, but that idle event can come much later, or never.

The id is available on the tool use event itself. A `user.tool_confirmation` event, which approves or denies a pending tool execution, has a `tool_use_id` field. Its value is the id of the `agent.tool_use`, `agent.mcp_tool_use` or `agent.custom_tool_use` event being answered, and that event has `evaluated_permission` set to `ask`. The developer should show the prompt for such events and copy their `id` into `tool_use_id`, with `result` set to `"allow"` or `"deny"`.